Rosa is building a bedtime-story app in Python. The words appear on screen as Claude writes them, but once a story ends she also wants the complete reply and a count of how many tokens were generated.

The Claude API Python SDK provides both through the `client.messages.stream()` helper. After the loop over `stream.text_stream` ends, she calls `stream.get_final_message()`, still inside the `with` block. It returns the full message, and the output token count is at `usage.output_tokens` on that object.

```python
with client.messages.stream(
    model="claude-opus-5-6",
    max_tokens=64000,
    messages=[{"role": "user", "content": "Write a story"}]
) as stream:
    for text in stream.text_stream:
        print(text, end="", flush=True)

    final_message = stream.get_final_message()
    print(f"\n\nTokens used: {final_message.usage.output_tokens}")
```

One request thus serves her live display and her token count.